An operations director is in a hurry and suggests sending suppliers a two-line note now and filling in details when they ask. Her buyer thinks this will end up slower and wants an argument for doing it properly.

The `supplier-quote-request` skill in Claude for Manufacturing is built on that argument: "The quality of the package determines the quality of the bids." According to the skill, a vague request produces defensive pricing, responses that cannot be compared, and a second round of questions that costs two weeks.

For that reason, most of the skill's work goes into making the RFQ (request for quote) package complete. When it cannot be completed, Claude is told to say precisely what is missing, listing every gap along with where the item should have come from. The buyer then has a specific list to show the director.